**Q: I've tried the fixes and the Safety Cases API still won't give me a particular flagged message. Is there anywhere else I can see what was said?**

Possibly, depending on your workspace. If it has a Case bucket, search that bucket for the message's Transcript. You don't have to guess the path: the Safety Case file records where the Transcript is located, in the field `transcripts[].object_key`. When no Transcript exists for the message, your own logs are the fallback for the investigation. Whichever route you end up using, respond to the Safety Case within its 7 days.